Two help desk agents at different companies compare notes. At Mei's company, a new analyst signed in to Claude with Google and saw "Account creation is blocked". At Owen's, a designer signed in the same way and ended up on a free personal account. Both companies are on Claude Enterprise plans and create seats through SCIM provisioning from Google Workspace.

The cause can be the same in both cases: an SSO/SCIM email mismatch. The person authenticates through single sign-on, but Claude finds no provisioned account with a matching email. The outcome depends on whether organization creation is restricted. With the restriction on, which is the recommended setting, the person is blocked entirely. With it off, the person bypasses the organization and creates or lands on a free personal account instead of the provisioned seat. Console organizations that use SCIM can show the same symptoms.